A data engineer named Tobias has one free afternoon and wants to learn how to check whether his prompts are any good. He opens Anthropic's prompt evaluations course in the anthropics/courses GitHub repository, sees nine lesson titles, and is tempted to jump straight to number 8 because it sounds closest to his project.

Anthropic advises otherwise. Its recommendation is to start from the beginning, with the first lesson, "Evaluations 101". The reason it gives is that "each lesson builds on key concepts taught in previous ones." Lesson 8, "Model-graded evals with promptfoo", therefore rests on ideas introduced earlier in the course. To follow Anthropic's advice, Tobias opens "Evaluations 101" first and works forward through the table of contents in order, reaching lesson 8 after the seven lessons that come before it.